`container` is an optional parameter in the `params` of a request within a Claude API Message Batch, created with the beta `POST /v1/messages/batches` endpoint. It is a container identifier for reuse across requests. The value can be given as a plain string or as a `BetaContainerParams` object, and null is accepted as well.